The MCP client manager is the part of an AI application that connects to the configured Model Context Protocol (MCP) servers. It stores the capabilities discovered on each server for later use. From that stored information, the application determines which servers can provide tools, resources or prompts, and whether they support real-time updates. In protocol version `2026-07-28`, a server reports its capabilities through the `server/discover` method.